How a Kubernetes cluster is run decides which URL Claude Workload Identity Federation (WIF) should be given. Running SPIRE means pointing at the SPIRE OIDC Discovery Provider and not at the API server. Being on Azure AKS, AWS EKS or Google Cloud GKE means using the provider-managed URL. A cluster that fits neither case, whether a different distribution or an unlisted managed service, uses whatever issuer URL it reports. The chosen URL is what gets registered with Anthropic as the federation issuer.